**Raw recording and cloud recording for Zoom meeting bots**

Meeting SDK Linux raw recording and cloud recording are the two recording paths that the Zoom plugin's meeting-bots guide distinguishes. Raw recording is the correct path when the bot should own the audio/video files or when AI processing must happen in real time. Cloud recording, which combines cloud recording settings, webhooks and the recordings REST API, is the correct path for Zoom-hosted MP4, M4A or transcript files after the meeting ends.